**Looking for a toggle that isn't there**

A bookkeeper who works alone has a Claude Max plan. She has heard that a server she connects can bring Claude instructions for a task in addition to tools, and she spends part of a morning searching her settings for the option that enables it.

There is nothing for her to enable. Skills from MCP servers, also called Skills over MCP, are on by default for Claude Pro, Max, and Ultra plans, and the Claude changelog says the feature is on for those plans "with no switch to set." Skills are the instructions for doing a task well. Once she connects an MCP server, it can give Claude skills alongside its tools. The arrangement differs on Team and Enterprise plans, where the feature became generally available in an off-by-default state.